Bringing a tool into a Claude API conversation midway does not have to invalidate what prompt caching has already stored. If the tool was declared as deferred, tool search can load it on demand and the existing cache entry survives. The setting that makes this work is `defer_loading: true` on the tool's definition. Requests that use both features should put their `cache_control` breakpoints on non-deferred tools, since a deferred tool isn't allowed to hold one.